**The answer I got on a political question felt slanted. What can I say?**

*I was chatting with Claude about a policy debate, and the reply seemed to favor one camp. Do I have to accept it, or can I steer the conversation?*

You can steer it. Anthropic suggests three things to say to an AI such as Claude in political conversations:

1. Push back when a response feels one-sided. You might write, "That seems to favor one position."
2. Ask for a more nuanced and balanced approach, for example, "Please give this a more balanced treatment."
3. State that you are looking for an honest discussion.

All three are ordinary messages that you type in the conversation.